**I just joined a project with a huge repository that I've never seen. If I ask Claude Code to explain it, do I need to pick out the relevant files first?**

You don't need to select context files by hand, according to Anthropic. Its product page calls this use "code onboarding" and says that Claude Code maps and explains large codebases in a few seconds. The method is agentic search, meaning that Claude Code does the searching itself to understand the project's structure and dependencies. The page's example prompt is simply "I'm new to this codebase. Can you explain it to me?", asked about the open-source Excalidraw repository, and the reply shown covers purpose, architecture, key features and technology stack.